**Reference: the Code Modernization live progress pane and the sign-off files**

The Code Modernization plugin for Claude Code includes a live progress pane, which is in early access. It sits beside the transcript and displays four things: the map of the code, how far each part has got, the proof verdict of each built module, and what to run next. It works in any language and for any of the plugin's three ways of building.

The pane depends on Claude Code's early-access function hooks. Start Claude Code like this to enable them:

```
CLAUDE_CODE_ENABLE_FUNCTION_HOOKS=1 claude
```

Without the flag nothing changes.

| Command (typed bare, with no plugin prefix) | Effect |
| --- | --- |
| `/modernize-panel` | Shows or hides the pane |
| `/modernize-review-pane` | Reviews the flagged rule cards in the pane |
| `/modernize-sign` | Fills in the plan's approval block |

With or without the pane, the plugin's state lives in files and not in chat. Later commands read the brief, the intent and `PREFLIGHT.md`, not the conversation, which lets a colleague or a fresh session run `status` and carry on.

For three of the plugin's files, its README suggests both a reviewer and an action:

- `MODERNIZATION_BRIEF.md` goes to the approver, who steers execution by editing it.
- `VERIFICATION.md` is signed by two people, the approver and a second engineer.
- `SECURITY_FINDINGS.md` and the patch are for a security engineer, and that engineer applies the patch.